Per-chunk read timeouts are what the Python libraries `requests` and `httpx` provide, and they reset every time a byte arrives. This matters when you poll Claude Managed Agents events over raw HTTP instead of using the SDK. Settings such as these are not wall-clock caps:

```python
timeout=(5, 60)       # requests
httpx.Timeout(120)    # httpx
```

Neither library has a total wall-clock timeout built in. A trickling response, caused by heartbeats, a wedged chunked-encoding body or a misbehaving proxy, can keep the call blocked indefinitely.